**With no held-out cases, are my eval scores worthless? Our Claude app's set was too small to split.**

They still carry information. An improvement that holds across reps (repeated runs of each prompt) is real signal, and you can use it to steer the next change. What an unsplit eval can't give you is a score from cases that were kept away from the analyzer, the step that reads transcripts and by design fixes the cases it sees. For that reason, the hill-climbing report labels the per-round scores as **directional**. The headline is an iterate-on number rather than a publish number. The same label applies when an eval goes unsplit because its metric is cross-case, such as ranking or pairwise ordering.